service-health is a skill in the Rootly plugin for Claude that assesses whether a service is down, healthy, or deteriorating. It reaches that assessment from the service's errors, latency, and traffic, together with their baselines. Intended uses include zero-traffic questions, recurring spikes, and health checks and trends. The plugin that contains it is listed in the Claude marketplace on claude.com.